The privacy handoff is part of Step 5 of the use-case-triage skill, which belongs to the ai-governance-legal plugin in Anthropic's claude-for-legal repository. It applies when a proposed AI use case involves personal data, such as employee data, customer data or behavioral data. The skill instructs Claude to flag that a privacy impact assessment (PIA) is likely required in addition to an AI impact assessment. The flag points the user to this command, if the privacy-legal plugin is installed, so the PIA can run in parallel:

```
/privacy-legal:pia-generation [use case]
```